**Runbook review: replacing the identity provider for a Claude Enterprise organization**

An Owner drafted this plan for an organization that has single sign-on (SSO) and SCIM, the directory sync driven by the identity provider (IdP), along with a connected Claude Console organization.

```
1. Delete SCIM directory
2. Stop Create/Update events in old IdP
3. Immediately set "Invite only" (Claude org only)
4. Delete SSO connection (roll back if needed)
5. Set up new IdP
```

**Lines 1 and 2 are out of order.** Stopping Create/Update events at the current IdP comes first, so no sync signals are sent during the migration. "Manage SCIM" > "Delete Directory" belongs after the change to "Invite only," because in that mode the deletion triggers no directory sync events, including deprovisioning.

**Line 3 has two errors.** Allow approximately one hour after disabling the pushes. Then set the mode under Global SSO Configuration on the "Identity and access" page of all connected organizations: claude.ai/admin-settings/organization for Claude and platform.claude.com/settings/identity for Console.

**Line 4 assumes a rollback that does not exist.** Deleting the connection ("Manage SSO," then "Delete connection" under Danger zone, then typing DELETE CONNECTION) can't be undone, and it signs out everyone with an email address on the verified domains. Turn off "Require SSO for Claude" and "Require SSO for Console" beforehand, or people can be blocked from signing in until the change takes effect.

**Two steps are missing:** verification and re-enabling provisioning.

```
1. Stop Create/Update events in old IdP
2. Wait ~1 hour, set "Invite only" on all connected orgs
3. Delete SCIM directory
4. Turn off Require SSO, delete SSO connection
5. Verify the deletion
6. Set up new IdP; test, then turn Require SSO back on
7. Re-enable provisioning
```